**One level lower without any change to the request body**

Pointing an existing Claude API request from Claude Opus 5 to Claude Opus 5.6 can drop its effort by a level even though no setting was edited. The reason is that an unspecified effort resolves to `high` on Claude Opus 5, while Claude Opus 5.6 resolves it to `medium`. Claude Opus 5.5 and Claude Sonnet 5.6 also start from `medium`. Naming a level in `output_config.effort` removes the dependence on the model's default.